**Sending Agent Platform traffic through an internal proxy**

Suppose the Claude apps gateway must reach Google Cloud's Agent Platform through `upstream-proxy.internal.example.com`, and that proxy expects a source label and a token. Two settings on the `vertex` upstream in `gateway.yaml` cover it: the proxy's address goes in `base_url`, and the label and token go in a `headers:` map.

```yaml
upstreams:
  - provider: vertex
    region: us-east5
    project_id: example-prod
    base_url: https://upstream-proxy.internal.example.com/v1
    auth: {}
    headers:
      x-source: claude-apps-gateway
      x-proxy-token: ${PROXY_TOKEN}
```

Strip the headers at the proxy if the provider shouldn't receive them, because otherwise it does. Upgrade every replica to Claude Code v2.1.277 or later first.